**Q: Can I have Claude halt rather than improvise if a page no longer matches the recorded demonstration?**

That is what Strict mode is for. Anthropic's May 13, 2026 article "Best practices for computer and browser use with Claude" suggests adding a strictness parameter to the context prompt sent when a recorded demonstration is played back. Under Strict, Claude is told to follow the steps exactly and to stop and report if the UI has changed too much. Anthropic says the mode is good for compliance-sensitive workflows where the exact sequence matters. The other two suggested modes are Adaptive and Goal-oriented. These recommendations were written for the Claude 4.6 family (Opus 4.6, Sonnet 4.6, Haiku 4.5) and Claude Opus 4.7.